**The playback prompt for recorded demonstrations**

In "Best practices for computer and browser use with Claude" (May 13, 2026), Anthropic presents a pattern in which a user records a task and Claude later receives that recording as context. Playback is the stage at which a user triggers the saved workflow, and Anthropic calls constructing its prompt the most important piece. The message has three parts: the user's intent, a context block explaining the demonstration format, and the recorded screenshots.

The context block tells Claude how to interpret annotated screenshots and how to adapt when the live UI differs. Anthropic's sample function lists the steps, explains the blue circles, and gives five instructions:

```python
def generate_playback_context(steps: list[WorkflowStep]) -> str:
    steps_description = "\n".join(
        f"Step {i+1}: {step.description}"
        for i, step in enumerate(steps)
    )

    return f"""<demonstration_context>
The user has recorded a demonstration showing how to perform this task.

RECORDED STEPS:
{steps_description}

ABOUT THE SCREENSHOTS:
- Each screenshot shows the screen state when an action was taken
- BLUE CIRCLES mark where the user clicked — these are recording annotations
- The blue highlighting is NOT part of the actual interface
- Your own screenshots will NOT have these markers

HOW TO USE THIS DEMONSTRATION:
1. Review all steps and screenshots to understand the complete workflow
2. Take your own screenshot to see the CURRENT page state
3. The blue highlights show which element to interact with — find it in your current view
4. Follow the same sequence of actions, adapting to any differences
5. If the UI has changed significantly, use judgment to find equivalent elements
</demonstration_context>"""
```

A `WorkflowStep` is one recorded action, and its `description` is the text printed after each step number. Once the three parts are gathered in a list called `content`, an `anthropic.Anthropic()` client sends them to Claude Sonnet 4.6 with the computer tool declared at 1280 by 720 pixels:

```python
response = client.beta.messages.create(
    model="claude-sonnet-4-6",
    max_tokens=4096,
    betas=["computer-use-2025-11-24"],
    messages=[{"role": "user", "content": content}],
    tools=[{
        "type": "computer_20251124",
        "name": "computer",
        "display_width_px": 1280,
        "display_height_px": 720,
    }],
)
```